Priya maintains an MCP server at a single HTTP address. Some of her users run older clients and some run newer ones, and she had planned to deploy two copies of the server just to watch both kinds of traffic.

The MCP Inspector makes the second deployment unnecessary. The 2026-07-28 revision of the Model Context Protocol changed the protocol substantially, so the Inspector has a per-server setting called the protocol era. Legacy means MCP before that revision, and modern means MCP as of that revision. The era is independent of the transport, so Priya can inspect the same HTTP URL as a legacy server or as a modern one.

She should expect the screens to differ between the two. Several Inspector tabs show different controls and different traffic depending on the era in effect. The Logs tab is one example.